One workload, a whole path, or a more complex pattern: each target calls for a different match when SPIFFE workloads federate with the Claude API. A single workload is named by its full SPIFFE ID, for instance `spiffe://prod.example.com/ns/inference/sa/worker`. A path takes a trailing `*`, as in `spiffe://prod.example.com/ns/inference/*`, and should be used only if all workloads registered beneath it share the same Anthropic service account. Both forms go in the federation rule's `subject_prefix`, which compares the JWT-SVID token's `sub` URI as opaque text. Harder patterns need a Common Expression Language (CEL) `condition`. Prefer the narrowest match that works.